**Comparing the pricing fields of the commerce merchant agent**

The pricing-promotions skill, which belongs to the merchant agent in Anthropic's `anthropics/commerce-agents` repository, draws figures from two places. Pricing context is what `get_pricing_context` returns for a listing. The staged change record belongs to a change that is held until a person approves it.

| Field | Comes from | Role |
|---|---|---|
| `max_price_delta_pct` | pricing context | bounds a permanent move |
| `max_promotion_discount_pct` | pricing context | bounds a promotion's depth |
| `margin_pct` | pricing context | margin figure to quote |
| `margin_before_pct`, `margin_after_pct`, `margin_impact` | staged change record | margin figures to quote |

The two caps differ in what they limit, but Claude is told to treat them alike in one respect: both are stated before a figure is offered. The range and caps are how the host's standing repricing rules and price bands reach the agent, since those rules live in the host's configuration.

The margin fields differ in origin and share a rule. Claude is to quote them and not compute its own, and a staging note therefore makes no claim about margin.

Floors come in two kinds, which the `min_price_basis` field distinguishes: the item's cost, or a store rule. Whenever a floor decides the answer, the skill has Claude say which kind applies. A promotion that would sell an included item under its floor calls for that item to be pointed out in the reply.

Returned data governs calendar wording as well. For promotions and date-bound moves, weekday names are taken from the returned dates, and Claude gives the dates alone when unsure.